A cron schedule that relies on @daily, on seconds or year fields, or on the characters L, W, # or ? cannot be carried over unchanged to a Claude Managed Agents deployment defined in Terraform. Neither extended cron syntax nor predefined shortcuts are supported there. The restriction applies to `schedule.cron.expression` in the Anthropic Terraform provider's `anthropic_beta_deployment` resource, which takes a POSIX expression of five fields.

```terraform
cron = {
  expression = "0 9 * * 1-5"
  timezone   = "UTC"
}
```